At a logistics startup that runs on Google Cloud, a platform engineer named Arjun is asked which revisions exist for the team's routing-report skill. He already signs in with the `gcloud` tool and wants to use those credentials.

With Google Cloud (Anthropic managed), the List Skill Versions call goes to `claude.googleapis.com` and authenticates with an access token that gcloud prints:

```bash
curl https://claude.googleapis.com/v1/projects/$ANTHROPIC_GOOGLE_CLOUD_PROJECT/locations/global/workspaces/$ANTHROPIC_GOOGLE_CLOUD_WORKSPACE_ID/invoke/v1/skills/$SKILL_ID/versions \
    -H 'anthropic-version: 2026-10-21' \
    -H "Authorization: Bearer $(gcloud auth application-default print-access-token)"
```

The URL carries the project, the location `global` and the workspace ID, followed by `/invoke` and then the ordinary endpoint path `/v1/skills/$SKILL_ID/versions`. The output of `gcloud auth application-default print-access-token` becomes the bearer token in the `Authorization` header. Arjun sets the project, workspace and skill variables, runs the command, and reads the versions from the `data` array of the reply.